**Older months show almost nothing per project**

*I extended my date range backward, and the early periods sit mostly in a row with no project ID. Did we lose the attribution?*

Timing likely explains it. In a Usage and Cost Analytics API report grouped by project and project tag, most usage from before reporting by project was available to your organization appears in rows without a project ID. Those rows have no tag value either.

A second timing effect can add to them: some usage had no project assigned at the moment it occurred, even though its session has a project. That usage also shows no project ID. Both cases are expected behavior of this beta, which uses the header `analytics-usage-cost-2026-08-24`.